Origin-scoped resource reads are a requirement of SEP-2640, the Model Context Protocol (MCP) Skills Extension (created 2026-04-23, status Final). A resource-read tool the model can call, such as the `read_resource` pattern, becomes a cross-server confused-deputy vector when untrusted skill content drives it. Host applications MUST bind these reads to the server the skill came from: a skill served by server A MUST NOT cause a `resources/read` against server B. A cross-origin read MUST wait for explicit per-call user approval that names both servers. Hosts MUST identify servers by a label they assign, not by the self-reported `serverInfo.name`.